`client.messages.stream()` is the method for streaming text from Claude with the `anthropic` Python library, as described in July 2024. The resulting stream has a `text_stream` attribute, and a for loop over `stream.text_stream` receives the text of Claude's response as it is streamed:

```python
# stream comes from client.messages.stream()
for text in stream.text_stream:
    print(text)
```